An empty user message is something a hand-written Go tool loop for the Claude Messages API should not send. It could arise because a `tool_use` stop, on rare occasions, comes with no tool call, which leaves nothing to report back. With the Anthropic Go SDK, the loop ends at that point by testing the slice of collected results before building the message, using `len(toolResults) == 0`.

```go
// toolResults is the []anthropic.ContentBlockParamUnion built from resp.Content
if len(toolResults) == 0 {
    break
}
messages = append(messages, anthropic.NewUserMessage(toolResults...))
```